**Last-block breakpoints write the cache for one request**

A last-block breakpoint is a `cache_control` marker on the final block of a request's `messages`. In a Claude API message thread (beta header `message-threads-2026-08-12`), it writes the cache on the request that carries it. Caching each new turn therefore takes a breakpoint on every request of the thread, not only on the one that created it. If a request has no breakpoint, it might still read part of the conversation from the cache.